**When the sandbox is missing a runtime or database client**

A repository may rely on a language runtime, a database client, or another tool that isn't among those preinstalled in a session's isolated sandbox. Claude can install it, provided the repository says how. For Claude Tag, which works on GitHub repositories from Slack, write the install commands into the repository's `CLAUDE.md` file; Claude executes them at the point where its task calls for the tool.